**What does `/written-consent` want me to check before a board consent goes around for signature?**

Six things. The corporate-legal `/written-consent` skill in Anthropic's claude-for-legal repository outputs these review prompts alongside the draft, covering resolution precision, date, exhibits, signatories, conflicts and outside counsel review for major actions:

```
BEFORE CIRCULATING — check:
□ Resolution language precisely describes the action (no vague approvals)
□ Correct effective date
□ All required exhibits attached and referenced
□ Authorised signatories named correctly
□ Any director conflicts disclosed or resolved
□ For major actions: outside counsel has reviewed
```

The last check is conditional: it applies to major actions only.